After a trade show, an event coordinator looks up an attendee and finds the record nearly bare: a name, a title, an email address and a few tags. She asks Claude for a profile anyway.

The contact-research skill in the Common Room plugin (anthropics/knowledge-work-plugins) calls this sparse data. Its example is a record with only name, title, email and tags, where `sparkSummary` is null. That property holds Spark, Common Room's research on background, influence signals and persona.

For such a record the instruction is "Don't fill the template." The skill tells Claude to do three things in place of the full profile: show only what Common Room returned, list what is missing, and add any web findings on the person's name and company. The coordinator gets a short answer that makes clear how little is on file.